The engineering lead at a freight-tracking company is drafting next year's roadmap. Her shipment summaries run on Claude Opus 4.7, and she needs to know how long she can count on the model before a swap has to be finished.

Anthropic publishes a retirement commitment for this model. Claude Opus 4.7 was released on April 16, 2026, and its retirement will come no sooner than April 16, 2027. The second date is the earliest possible one, not an announced shutdown day. She can plan on the model staying available until at least April 16, 2027, and book the migration before then. Claude Opus 5.6, the current Opus model, is the target that Anthropic suggests considering.